Before any design is generated for a before-and-after post that uses two of the owner's photos, two things happen for each photo: its upload is polled until it succeeds, and its asset ID is recorded. Canva generation waits for both. This ordering is shown with Okonkwo Mechanical, a sample HVAC business, in the worked example that accompanies the social-content-engine skill in Anthropic's small-business plugin.